When an MCP client has sent a request and later wants the work stopped before it finishes, version 2026-07-28 of the Model Context Protocol (MCP) specification gives it a way to say so. The client SHOULD tell the server, through a notification message, that the earlier request ought to be terminated. This optional feature is called cancellation. Over stdio the message is `notifications/cancelled`. Over Streamable HTTP no such message is expected, because closing the request's SSE response stream serves as the signal.